**Deciding between one rebuild and two**

Before checking an inclusion proof for an Access Transparency event, look at which optional fields the event has as strings. With none, build an entry for every schema version that the beta transparency log (Claude Compliance API) uses: the JSON stays the same, while the leading byte, and with it the hash, changes. With a string `user_profile_id`, skip `0x01`, whose field set lacks that key, and build only `0x02`. One matching hash is enough for the event to pass. The schema versions being chosen among, `0x01` and `0x02`, are the leaf versions.